**Q: I'm new to async tool results on the Claude Messages API. If my slow tool is still running and Claude has run out of things to do, how does it pause?**

It calls the wait tool, which you must declare in `tools` whenever you use async tools (answering a call with `status: "running"` and sending the outcome later). The declaration sits next to your own tools:

```json
{ "type": "wait_20261101", "name": "wait" }
```

Claude calls `wait` when it has nothing else to do or say until a result arrives. Your application is the party that answers that call, with a `tool_result` block. The actual pause therefore takes place in your code: you hold back the answer to `wait` until the slow tool's result is ready.